**Q: How can I tell from the update response where a Claude Tag credential will actually be sent?**

Look at two arrays. In Anthropic's example response for Update Bundle Credential, a beta Claude API endpoint, the credential's scope appears as `allowed_hosts` and `path_prefixes`:

```json
{
  "allowed_hosts": ["api.example.com"],
  "path_prefixes": ["/api/v1/"]
}
```

`allowed_hosts` lists the hosts to send the credential to, and `path_prefixes` lists the starts of the paths to send it to. Here that means the host `api.example.com` and paths beginning with `/api/v1/`. If you change either field in an update, you send the whole list. You must also include the secret if the change lets the credential match requests that it did not match before.